Knowing what will disappear and saving what you need are the last jobs before Terraform permanently removes a Slack channel from Claude Tag, whose API is a beta for Claude Enterprise organizations. Some of the configuration that removal deletes, such as the list of plugins, never appears in Terraform, so review the channel in claude.ai. Transcript export follows that review, and the transcripts refer to the channel by its agent ID. With both finished, delete the resource block and run the second `terraform apply`, which destroys the channel resource.